Listing Zoom Contact Center routing profiles needs no separate list scope in the Zoom plugin's granular OAuth scopes reference, which Anthropic's knowledge-work-plugins repository hosts, because one read scope serves both the get and the list endpoint. Consumer and agent profiles are kept apart, with four admin scopes apiece. The agent set is:

```
contact_center:read:agent_routing_profile:admin
contact_center:write:agent_routing_profile:admin
contact_center:update:agent_routing_profile:admin
contact_center:delete:agent_routing_profile:admin
```

The consumer set has the same four actions on the resource `consumer_routing_profile`.